**I thought ZDR terms and EFS terms were basically one agreement with Anthropic. Which guide do we follow if we signed only ZDR?**

Follow the User profiles guide. The zero data retention (ZDR) terms and the Enterprise Frontier Safeguards (EFS) terms are accepted separately, and a company that accepted only the ZDR terms is not on the path for offering EFS to its Claude customers.

A user profile is an API record that lets Anthropic distinguish one customer's or application's requests from your own and from other customers'. To offer EFS, the beta feature that puts customers' safety data in a bucket you or they hold, your company would need Anthropic's approval and would accept the terms as part of the one-time organization setup.